On election night, a local newsroom runs several Claude agents together to check claims against published results. The developer wants them to hurry but is unsure where that instruction belongs, and would like an example to start from.

The message that time matters has two possible homes: the agent's first `user` message or its system prompt. It pairs with a second change, which is showing the elapsed time on every request.

Working code exists in the Claude Cookbook recipe "Multi-agent teams under latency pressure and budgets", which applies both changes to a team of agents. The notebook is at `patterns/agents/latency_multi_agent.ipynb` in the `anthropics/claude-cookbooks` repository on GitHub.

These signals can cost accuracy. A single Claude Opus 5.5 agent at `medium` effort scored 4.1 points lower on average on the DRACO benchmark, so the newsroom should test on its own claims first.